Elif asked Claude about a journal's AI rules and got a fluent paragraph, but she can't tell which sentences came from the policy. Checking it would mean rereading the whole document.

The Claude Academy course AI Fluency for Scientists (beta) solves this by specifying the answer format. After listing her questions about the policy, she adds:

```
For each question, give me a one-sentence answer, the exact quote it rests on, and the heading of the section the quote is in. If the document doesn't answer a question, say so, and tell me which other document might.
```

The quote and heading give Elif a precise spot to verify each answer. The last sentence handles gaps: Claude is asked to flag an unanswered question and suggest another document to consult.